Before TypeScript code can call Claude through Microsoft Azure AI Foundry with Anthropic's library, the library has to be added to the project from npm. One command does this, and it takes the full scoped package name of the Anthropic SDK for Microsoft Foundry, which is `@anthropic-ai/foundry-sdk`:

```bash
npm install @anthropic-ai/foundry-sdk
```